When a Component View user of the Zoom Meeting SDK for web asks about breakout rooms, the answer depends on the goal, which may be automating the rooms or simply working with the built-in UI. Automation calls for two further checks: pinning down the exact SDK version and view, and verifying that the required API exists for that view, since parity with Client View should not be assumed. The partner-built Zoom plugin for Claude, in the anthropics/knowledge-work-plugins repository, sets out this sequence as the "Recommended Answer Pattern" of its Component View breakout rooms reference.